A team's own AI policy may impose a use restriction, and a vendor's terms can't be consistent with it if the team signed something different. For that reason, a review of vendor terms in Anthropic's ai-governance-legal plugin draws on `## AI policy commitments` as well as `## Vendor AI governance`. Both headings sit in the practice profile at `~/.claude/plugins/config/claude-for-legal/ai-governance-legal/CLAUDE.md`. Reading that profile, and checking that its vendor governance positions are filled in, is the first instruction given to Claude by the vendor-ai-review skill in anthropics/claude-for-legal.